Keyword research, rank tracking, gap analysis and site audits are the four tasks named in the headline description of one Claude marketplace plugin. That description presents them as part of search engine optimization (SEO) and competitor analysis, done with live search data. The plugin is called OpenRush, and its page sits at https://claude.com/marketplace/plugins/openrush.